**An uploaded file versus a screenshot of the form**

When Claude fills in a web form and attaches a file, the file itself never leaves your environment, and neither does the browser session. A screenshot of that form is different once your code returns it: like returned page text and tab state, it counts as API request content. Standard retention covers such content unless your organization has a zero data retention (ZDR) arrangement, which then applies. This split describes the browser use tool, `browser_toolset_20260801`, which is eligible for ZDR subject to restrictions on Covered Models.